The Video SDK Windows 5-Minute Preflight Runbook, in the partner-built Zoom plugin of anthropics/knowledge-work-plugins, is organized into eight numbered parts:

1. Confirm Integration Surface
2. Confirm Required Credentials
3. Confirm Lifecycle Order
4. Confirm Event/State Handling
5. Confirm Cleanup + Upgrade Posture
6. Quick Probes
7. Fast Decision Tree
8. Source Checkpoints

The list is meant to be used before deep debugging of a Zoom Video SDK integration on Windows.